**Q: We only use the synchronous client of the `anthropic` Python SDK, so the 1.x raw-response changes can't affect us, right?**

They can. The awaiting rule is async-only, but a second change hits both clients: on objects returned by `.with_raw_response`, the 0.x attributes `.text` and `.content` have turned into method calls in 1.x. Note that one of them also changes its name, since `.content` maps to `.read()`.

| 0.x | 1.x sync | 1.x async |
|---|---|---|
| `r.text` | `r.text()` | `await r.text()` |
| `r.content` | `r.read()` | `await r.read()` |

Here `r` is the raw response. Search your sync code for both attributes on such values and convert them during the upgrade.